**Markup for an "Old patterns" block**

The "old patterns" layout separates a current approach from a retired one inside an Agent Skill on Claude Platform. `## Current method` names the endpoint to use, and `## Old patterns` wraps the legacy one in a `<details>` element whose `<summary>` carries the deprecation date. The endpoints here are illustrative `example.com` addresses.

```markdown
## Current method

Use the v2 API endpoint: `api.example.com/v2/messages`

## Old patterns

<details>
<summary>Legacy v1 API (deprecated 2025-08)</summary>

The v1 API used: `api.example.com/v1/messages`

This endpoint is no longer supported.
</details>
```